**Two requests side by side: a conversation turn and a background compaction call**

An application that uses background compaction on the Claude API makes two kinds of call through the Python SDK's `client.beta.messages.create`. One answers the user. The other asks Claude for a summary, the compaction block, while the conversation goes on. Anthropic's Python example configures them as follows.

| Setting | Conversation turn | Compaction request |
| --- | --- | --- |
| `model` | `claude-opus-5-6` | `claude-opus-5-6` |
| `system` | `SYSTEM` | `SYSTEM` |
| `betas` | `["compact-2026-09-04"]` | `["compact-2026-09-04"]` |
| `max_tokens` | `8192` | `16000` |
| `messages` | `history` | `history.copy()` |
| `compaction` | not passed | `{"type": "summarize"}` |
| Invocation | called directly | `executor.submit` |

No parameter in the table makes the request asynchronous. The concurrency comes from the language's own tool, in this case a `ThreadPoolExecutor(max_workers=1)`. The program stores `sent = len(history)`, submits the call with a copy of the history, and proceeds to the next turn without waiting for the result.

The compaction request is the same one that the regular compaction loop sends, and it returns the same block. This beta pattern alters just two things: the request overlaps with the conversation, and the swap of old messages for the block happens once the block arrives. Continuing from the summary works as it does in the loop, and so does dealing with a missing summary or an error.

Running both columns together has two consequences. First, the compaction request is subject to rate limits like any other request, and the application holds two open requests while it runs. Second, the conversation turns still send the full, growing history until the swap. The compaction request therefore has to start while the context window can still fit the turns that arrive in the meantime.